A bookkeeper runs an agent that drafts a monthly expense summary. Impatient, he noted the report's file identifier while the job was still working, and his later download came back "not found."

The file was not lost. In Claude Managed Agents, an agent writes its output files to `/mnt/session/outputs/`. According to the CMA API reference in Anthropic's launch-your-agent skill, those files are re-finalized under a new `file_id` when the run settles, so an ID captured mid-run can return 404 on `/content`.

The reference advises listing files only after the session, which is one run of the agent, shows a `status` of `idle`. If a download has already returned 404, the bookkeeper lists the files again with `GET /v1/files?scope_id=$SESSION_ID`, finds the report under its fresh ID, and downloads that one.